An engineer is moving a sports statistics bot from single Messages API calls to Claude Managed Agents. In the old code, every request told the web tools which league sites they could visit. He wonders where that rule goes now that the tools belong to an agent.

The field names carry over unchanged: `allowed_domains` and `blocked_domains`. Their location is what moves. In Managed Agents, which is in beta and requires the `managed-agents-2026-04-01` header, the lists go on the `web_search` and `web_fetch` entries of the agent toolset. These are the toolset's `configs` entries, and each takes one of the two lists.

Because each tool has its own list, he sets `allowed_domains` to the league sites on the `web_search` entry and again on the `web_fetch` entry. The two tools may also have different restrictions. Each list can hold at most 64 ASCII domains.